**Q: Our finance workbook has to stay in Excel. Should I use Claude Sheets or Claude for Excel?**

Use Claude for Excel. It brings Claude to files you already keep in Excel, and Claude for Google Workspace does the same for a file that has to stay in Google Sheets.

Claude Sheets works the other way around: it puts a spreadsheet inside Claude. It suits trackers, budgets, plans, and models that you and your team build and update with Claude. You can also import an existing file into Claude Sheets and export it as .xlsx, but the beta doesn't support Excel macros, VBA, Power Query, DAX, or print layout. Claude Sheets is available on Pro, Max, Ultra, Team, and Enterprise plans.